**Q: I run an application security team and I'm used to treating finding and fixing bugs as separate jobs. Why does Anthropic pitch Claude doing it all as one loop?**

The reason Anthropic gives is speed relative to attackers. Its cybersecurity solutions page puts it this way: "As offensive capability accelerates, the find-and-fix loop has to close faster." The find-and-fix loop is the cycle from discovering a vulnerability to patching it. Anthropic's answer to that pressure is for Claude to run threat modeling, discovery, verification, triage, and patching as one continuous loop on a codebase, with context carried across every stage so that a finding reaches the fix with its full history.